# Code review: a note split into its own `user` message

A pull request tried to clear a Messages API error in an agent that uses async tools on the Claude API. The agent had answered a tool call with a running result (`status: "running"`), and later sent the final output as a late result, which is a `tool_result` that follows the call's earlier running result. The error read `` `tool_result` blocks must come before other content ``. The author moved the user's note out of the result's message, so `messages` ended like this:

```json
[
  {"role": "user", "content": [
    {"type": "text", "text": "Keep the summary short."}
  ]},
  {"role": "user", "content": [
    {"type": "tool_result", "tool_use_id": "toolu_example",
     "status": "completed", "content": "The build passed."}
  ]}
]
```

**Reviewer's comment**

This change produces the same error. The check fires whenever other content, text and images included, precedes a late result, and a message boundary doesn't hide the note. The Messages API merges consecutive `user` messages, so it treats these two as a single message in which the text block comes first and the late result second.

For content that stands in its own `user` message right before the late result, either move it behind the results or drop it. Claude should still read this note, so move it:

```json
[
  {"role": "user", "content": [
    {"type": "tool_result", "tool_use_id": "toolu_example",
     "status": "completed", "content": "The build passed."},
    {"type": "text", "text": "Keep the summary short."}
  ]}
]
```

If the note were obsolete by the time the build finished, deleting the first message of the original pair would clear the error as well.